An engineer on a payroll software team usually tweaks vendor Terraform to suit house style and approves each apply without reading it. Today she is provisioning the Amazon S3 bucket that will connect to her organization's Claude workspace.

Both habits need to go for this file, which creates customer-owned storage for Enterprise Frontier Safeguards (beta): the bucket for a workspace's Sealed Safety Data, its KMS key, and the IAM roles that Anthropic uses. The commands in the Claude Console's **Connect storage** dialog already hold her values, so she runs them from the folder containing the file and leaves the file unedited.

Terraform shows a plan before asking for confirmation. She reads it before typing `yes`, on the first apply and on every later one. If that first plan lists anything to destroy, she stops there and doesn't confirm.